An employment lawyer contributing to a Claude for Legal plugin wants back-pay calculations for overtime claims to be complete every time, and he worries that the skill leans on whatever statute the model recalls. The contributing guide in anthropics/claude-for-legal addresses this directly: an FLSA back-pay computation should not get the regular-rate formula right only because the model happens to remember §207(e). The skill should have a §207(e) checklist that forces four things into every answer:

1. the inclusions
2. the 0.5× vs. 1.5× posture
3. the liquidated-damages doubling
4. the statute-of-limitations (SOL) lookback

This follows the guide's principle that a skill's own instruction file, `SKILL.md`, should carry the knowledge it needs. He writes the checklist into that file. The output remains, like every output from these plugins, a draft for attorney review.